**Design note: MCP keychain failures in a long-running Agent SDK application on macOS**

This note covers an application built on the Claude Agent SDK (TypeScript or Python) that stays running on a Mac and uses an OAuth MCP server.

*Failure to expect.* The keychain can become readable only after a request has been sent without the stored sign-in. In Agent SDK and `claude -p` runs on macOS, that request fails with:

```text
A request to MCP server "<name>" was sent without your stored credentials, so the server rejected it. The credentials are available now. Try again.
```

Before Claude Code v2.1.307, a run on a Mac whose login keychain was locked reported the server as needing authentication instead.

*Recovery path.* The running application calls `reconnectMcpServer()` in TypeScript or `ClaudeSDKClient.reconnect_mcp_server()` in Python, or it starts a new session. Other surfaces differ: a `claude -p` command is simply run again, and in an interactive session the user reconnects the server from `/mcp` if it shows as failed and asks Claude to retry.

*Operator step.* When the error asks for the keychain to be unlocked, the operator runs `claude doctor` in the shell session used for Claude Code. The unlock command is right in two cases: a `macOS Keychain is not writable` warning suggests `security unlock-keychain`, or that shell lacks a `claude` command.

```bash
security unlock-keychain ~/Library/Keychains/login.keychain-db
```

The operator skips it when the report has no keychain warning. A warning reading `Unlocking the Keychain won't help` also means skipping it, and following that warning's own fix.